Replies from Claude Tag that intermittently never appear in Slack, when sessions run in a Claude Code self-hosted environment (public beta, Team and Enterprise plans), point to a hook that isn't running. Use `claude --version` to verify the runner is on v2.1.229 or later, since earlier versions disregard hooks handed to them. Then verify that `python3 --version` succeeds inside the runner image, as the hooks are run with `python3`. Check too that no settings file disables hooks. The hook at issue is the reply reminder, supplied by the control plane.